A project manager has four weeks set aside for trying out AI models and fears most of it will vanish into purchasing paperwork and account setup. She looks for a team that avoided this. Kai, a cybersecurity startup that accesses Claude through Amazon Bedrock, is one such case.

According to the Kai case study on claude.com, Bedrock's identity, access control, and logging patterns were already in place when Kai ran its evaluation. The team therefore spent its time testing model quality against real workflows instead of on procurement and security setup. Consolidation also mattered to Kai. Co-founder and CTO Damiano Bolzoni said, "Using fewer vendors means leaner infrastructure and tighter control over how customer data is handled."